A product manager for a booking app spends her weeks in workshops collecting requirements, then waits while analysts write a document that designers must interpret. She wants a shorter path from customer complaints to an agreed design. Anthropic's AI-native SDLC playbook, a guide to the software development lifecycle (SDLC), changes both early stages. In the Plan stage, Claude synthesizes pain points straight from the sources and captures them in `intent.md`, a file that is human readable and machine actionable. That replaces requirements gathered by committee, distilled through workshops and sign-offs, and written up by hand. In the Design stage, requirements and design are compressed into one working session with an agent. The session is guided by standards encoded as skills and versioned in git, in place of a spec written by analysts and parsed by designers.